**Org developer role = access to all workspaces?**

*Giving six engineers the developer role in our Claude Platform organization. Enough for them to use the three workspaces we created, or more steps?*

More steps. Members whose organization role is user or developer must be added to each of those workspaces manually; the organization role alone doesn't put them in. For your three workspaces, add each engineer to every one they need.

An organization user or developer can be assigned any of these four workspace roles:

- Workspace Admin
- Workspace Developer
- Workspace Limited Developer
- Workspace User

Workspace Billing is not among the choices, since it is inherited from the organization `billing` role. Automatic access to workspaces is reserved for organization admins and billing members.